Two data scientists share the same GPU server, and both protect their private keys with a passphrase. On one laptop, Claude Desktop asks for the passphrase and the remote session opens. On the other, no prompt appears and the key is never used.

The difference is which SSH client Claude Desktop connects with. With the device's OpenSSH client, the app asks for an identity file's passphrase once the host's key is verified. The built-in SSH client, the app's own library, skips any identity file that has a passphrase. The second scientist has two fixes: load that key into the SSH agent, or use an unencrypted key. A Microsoft Store install of Claude Desktop is an exception on the OpenSSH side: even with `sshTransport` set to `system-openssh`, it can't ask for a key passphrase.